Of the five Opus models that accept task budgets on the Claude API, two are missing from Microsoft Foundry (hosted on Azure). Task budgets are a beta in which a Messages API request names an advisory token amount for a full agentic loop. The same two models do work with the feature on Foundry (hosted on Anthropic), on Claude Platform on AWS, and on both the Google managed and Anthropic managed forms of Claude Models on Google Cloud. They are Claude Opus 4.7 and Claude Opus 5.6.